**What does the sequence script bundled with binder-gauntlet take in, and what does it report?**

The script is `scripts/sequence_profile.py` in the binder-gauntlet skill of anthropics/life-sciences, and it uses only the Python standard library. It accepts one sequence or many, supplied either as a FASTA file or through `--seq`. The result is the sequence-level table for Part B, the skill's developability profile, with one row per design, written as CSV or, with `--json`, as JSON. The table covers size, pI and net charge, GRAVY, A280 measurability, cysteines, liability motifs with their positions, hydrophobic and charged windows, and candidate protease sites.